**How to check subsection 9.4.4, Safety Analyses, in a drafted protocol**

Use this checklist on a draft produced by the clinical-trial-protocol skill from Anthropic's anthropics/healthcare repository. Each item reflects what the skill specifies.

1. Confirm that adverse events (AEs) are coded in MedDRA by System Organ Class (SOC) and Preferred Term (PT), and that percentages use the safety population as denominator.
2. Look for seven summary categories: any AE; treatment-related AEs (Possible, Probable or Definite); CTCAE Grade 3-4 AEs; serious AEs; AEs leading to dose reduction; AEs leading to discontinuation; and fatal AEs (Grade 5).
3. Verify that AE comparisons between arms are descriptive only. Formal testing is not planned, but a risk difference is allowed if clinically relevant.
4. Find the separate serious AE table, with SOC and PT frequencies, relationship to intervention, and outcomes (resolved, ongoing, fatal, resolved with sequelae). AEs leading to discontinuation need another table.
5. Check that deaths have individual listings with narratives covering cause, relationship to intervention and timing relative to the last dose.
6. Review the laboratory shift tables, which run from baseline CTCAE grade to worst post-baseline grade for hemoglobin, absolute neutrophil count (ANC), platelets, creatinine, ALT, AST and bilirubin.
7. Make sure every parameter has a Potentially Clinically Significant threshold. Examples are hemoglobin <8 g/dL, ANC <1.0 × 10^9/L and ALT >3× the upper limit of normal.
8. See that vital-sign outliers are counted, such as systolic blood pressure >180 mmHg or heart rate >120 bpm.
9. Where ECG or cardiac assessments apply, expect frequencies of corrected QT interval >480 ms or an increase >60 ms, and of left ventricular ejection fraction decline >10% or a value <50%.
10. For devices, expect malfunctions, device-related infections, need for removal or revision, and predicate device rates if available.